**Key Management System (KMS) for Claude API keys**

A Key Management System (KMS) is a centralized solution for storing, accessing and managing secret keys, including Claude API keys. It is recommended as an organization scales and its number of secrets grows. A KMS keeps all secrets in one encrypted location, applies fine-grained access controls over who can view or use specific keys, and records audit trails of access and changes. It also makes regular key rotation easy. Many KMS solutions integrate with popular cloud platforms and development tools.